**`left_mouse_down` (Claude Messages API browser toolset)**

`left_mouse_down` is a browser toolset action in the Claude Messages API that presses and holds the left mouse button at a viewport coordinate. Its `target` is a `BrowserCoordinateTarget`, a point in viewport pixels, and `tab_id` is optional. It is paired with `left_mouse_up`, which releases the button, to perform a custom drag. An example input:

```json
{"target": {"type": "coordinate", "x": 120, "y": 300}}
```